A rail operator's nightly bot keeps a cached spreadsheet of everyone's Claude Enterprise cap so that it can judge requests for more budget, and the spreadsheet is often stale. The cache can go. In the Spend Limits API, which is for Claude Enterprise organizations only, a pending increase request arrives with enough context to decide without a separate lookup.

Each pending request from `GET /v1/organizations/spend_limit_increase_requests` carries `actor.user_id`, which identifies the requester, and a live `spend_summary`. The summary holds the requester's current effective `amount`, meaning the cap that applies now, and their `period_to_date_spend`. In Python the bot gets them with `client.beta.organization.spend_limits.increase_requests.list(status=["pending"], limit=100)`, using an Enterprise Admin API key with `read:spend_limits`. The request has no requested amount, so the bot supplies the new cap when approving.